**Waiting for a decision on free research credits**

A researcher who applies to Anthropic for free API credits in the middle of a month waits until the next review date, because applications are evaluated once a month, on the first Monday. Work that cannot wait that long can proceed on purchased API credits while the application is pending. This monthly cycle belongs to the External Researcher Access Program, Anthropic's support for AI safety and alignment research that it considers high priority.